How do core prompting principles carry over to agentic systems, the kind that plan, act, and adapt? One session at Code w/ Claude 2026 takes up that question, covering how to apply those principles when the system being prompted is an agentic one. That session is titled "The prompting playbook."